To show how price per share varies with two discounted cash flow (DCF) assumptions, the values are arranged in a grid with one row per weighted average cost of capital (WACC) and one column per terminal growth rate. In the illustrative data below, six WACC values and five growth rates give a six-by-five NumPy array, and 59 is the price at a WACC of 9.0 and growth of 2.5.

```python
import numpy as np

wacc_values = [7.0, 8.0, 9.0, 10.0, 11.0, 12.0]
terminal_growth = [1.5, 2.0, 2.5, 3.0, 3.5]

# Price per share matrix (rows = WACC, columns = terminal growth)
dcf_sensitivity = np.array([
    [66, 71, 76, 82, 89],
    [58, 62, 67, 72, 78],
    [52, 55, 59, 63, 68],
    [47, 50, 53, 56, 60],
    [42, 45, 48, 51, 54],
    [39, 41, 44, 46, 49]
])
```

Task 4 of the initiating-coverage skill in `anthropics/financial-services` names this array `dcf_sensitivity`.